**`permissions.deny` example for Claude Desktop's tool servers**

This `permissions.deny` list, placed in Claude Code managed settings, denies the MCP servers that Claude Desktop adds to Code tab sessions, using the names Desktop gives them:

```json
{
  "permissions": {
    "deny": [
      "mcp__ccd_*", "mcp__terminal", "mcp__scheduled-tasks",
      "mcp__Claude_Browser", "mcp__computer-use", "mcp__claude-in-chrome",
      "mcp__Claude_Code_iOS_Simulator", "mcp__mcp-registry", "mcp__visualize"
    ]
  }
}
```

The rules reach beyond the desktop app. If the Claude Code terminal CLI reads the same settings, Claude also loses the CLI's built-in `computer-use` and `claude-in-chrome` servers there.